**Versioning in Claude Managed Agents**

Claude Managed Agents saves every change to an agent as its own version, and new sessions can be pointed back to a previous version when needed. Carl Johnson, a sales development leader at Anthropic, said that this versioning makes iteration less expensive. His example was Anthropic's buying agent for inbound sales: the team was on v7 about a week into internal testing, and it kept shipping prompt changes weekly after launch.